**Overengineering: three forms it takes in Claude Opus 4.5 and Claude Opus 4.6**

Overengineering, which Anthropic also labels overeagerness, is a tendency of Claude Opus 4.5 and Claude Opus 4.6. It appears in three ways: the model creates extra files, adds abstractions that are unnecessary, or builds in flexibility nobody requested. The fix lives in the prompt. When you observe the behavior and don't want it, add specific guidance directing Claude to keep its solutions minimal.